**The Zod type-safe pattern in the mcp-builder guide**

`UserSchema` is the example Zod schema that the mcp-builder skill's Node/TypeScript MCP guide (anthropics/skills, for projects already on SDK v1) uses to show type-safe API calls. Zod supplies runtime type validation. The schema is defined once, the TypeScript type is derived from it with `z.infer`, and the API response passes through `parse` before it is returned:

```typescript
const UserSchema = z.object({
  id: z.string(),
  name: z.string(),
  email: z.string().email(),
  team: z.string().optional(),
  active: z.boolean()
});

type User = z.infer<typeof UserSchema>;

async function getUser(id: string): Promise<User> {
  const data = await apiCall(`/users/${id}`);
  return UserSchema.parse(data);  // Runtime validation
}
```

The guide marks a `Promise<any>` version as bad.